A real estate agent has heard that movement instructions should stay out of her video prompts, yet she wants the presenter to turn and smile while delivering the last line. She isn't sure whether that is allowed.

It is. The first-frame reference in the QuickDesign skill (anthropics/claude-plugins-community repository) separates two kinds of prompt line for the Seedance video model. Action lines describe what the subject does, and the reference says that Seedance respects them well. Camera-motion lines describe how the lens moves, and Seedance ignores or randomizes those. Subtle character motion tied to a specific beat is fine, as in "Her head turns toward the camera with a soft smile". By contrast, "The camera slowly orbits around her" is pure camera direction, which the reference calls unreliable. The agent can check each line by asking whether the person or the lens is doing the moving.